`{type: "disabled"}`, given explicitly as the `thinking` value in a Claude API request, splits models into two groups. Opus 4.8 and Opus 4.7 accept it. Fable 5, Fable 5.1, Fable 5.2, Mythos 5, Mythos 5.1 and Mythos 5.2 return a 400 for it, whatever effort level the request uses. For the Fable and Mythos models, the correction is to omit the `thinking` parameter entirely, so this field should not be sent:

```json
{"thinking": {"type": "disabled"}}
```